`OTEL_METRICS_EXPORTER`, `OTEL_LOGS_EXPORTER`, and `OTEL_TRACES_EXPORTER` can suppress Claude Code's `host.name` and `host.id` attributes: if any of them lists `console`, the attributes go missing even with `OTEL_RESOURCE_INCLUDE_HOST=1` set on v2.1.326 or later. Remove `console` from all three, and the attributes arrive at your other exporters. Per-signal endpoint variables matter too. A value that isn't a URL, such as a bare `10.0.0.1:4317`, should be rewritten:

```bash
export OTEL_EXPORTER_OTLP_METRICS_ENDPOINT=http://10.0.0.1:4317
```